A problem in the Model Context Protocol (MCP) specification should be reported to the modelcontextprotocol/specification repository at https://github.com/modelcontextprotocol/specification. That direction comes from the security policy of anthropics/claude-ai-mcp, the GitHub repository about MCP integration in Claude.ai, whose Out of Scope list begins with issues in the protocol specification and gives this link as their destination.